A Server-Sent Events (SSE) stream that carries Claude's replies from a two-way Claude Code channel can sit quiet between messages, and it should stay open during that time. In a TypeScript server on Bun, the setting that prevents idle streams from being closed is `idleTimeout: 0`. It is passed with the port and loopback address when the listener starts: `Bun.serve({ port: 8788, hostname: '127.0.0.1', idleTimeout: 0, ... })`. Local web pages can still reach that address, so `Host` and `Origin` checks remain necessary. As a research-preview feature, channels work for Team and Enterprise only after the organization enables them.